**Does the outside-counsel status run in the litigation-legal plugin happen every Friday automatically once I install it?**

No, on both points. The cadence of `/litigation-legal:oc-status`, the command in Anthropic's Litigation Counsel Plugin that drafts status-request emails to outside counsel, is weekly on Monday morning, and it applies only when the run has been scheduled. You register the schedule with this command:

```
/litigation-legal:oc-status --setup-schedule
```

The plugin's README notes that its scheduled-tasks integration, like its Gmail integration, requires an MCP server configured in your environment and is not bundled with the plugin.